**Q: What does `web_tools.max_content_tokens` do?**

On a self-hosted Claude Managed Agents server, it limits how many tokens of each fetched page the model reads. The cap is counted per page, so it applies each time an agent pulls a page with `web_fetch`, and it covers every agent on the server. Two things to know before you add it: putting it in your settings also turns on web tools, which are off by default, and you have to apply the change after editing. It sits alongside the other server-wide limits, `web_tools.allowed_domains` and `web_tools.blocked_domains`, which deal with domains instead of page length.